**Q: My Claude Code mod rewrites part of the system prompt. How do I push an update mid-conversation, and does it cost anything?**

Make your hook run again by invalidating it, then return the `breakPromptCache` field. For a system prompt section:

```js
$.ui.invalidate('prompt.section')
// returned from the prompt.section hook:
return { text, breakPromptCache: true }
```

For a tool description, call `$.ui.invalidate('tool.describe')` and return `{ description, breakPromptCache: true }` from the `tool.describe` hook.

Claude gets the changed text on the next turn. There is a cost: the prompt cache starts over, which makes that turn slower and more expensive. The `breakPromptCache` field requires Claude Code v2.1.321 or later.